An IT administrator named Priya is deciding which Claude Desktop build to roll out to her company's Macs. Staff keep complaining that after they rename a project folder, their cloud session loses it and they have to connect it again.

Claude Desktop has a prompt for this case: on macOS 14 or later, it can find a connected folder at its new location and ask whether to keep it connected. The version she needs depends on who hosts the sessions. For cloud sessions that Anthropic hosts, the prompt is available in Claude Desktop 6.6395.0 or later. If her organization hosts sessions on its own servers, 6.6395.0 isn't enough and a newer version is required.

Updating doesn't repair existing connections. A folder last connected with a version that lacks the prompt won't trigger it after an update, so staff need to connect such a folder again.